**Four values that Kubernetes sandboxes need to use the proxy**

Once the server side of the egress gateway is on, a self-hosted Claude Managed Agents deployment on Kubernetes still needs four values for its sandboxes. These are the gateway's IPv4 address in the Service range, the names of the server's two Services (`cma-server` and `cma-server-egress` in a new install, listed by `kubectl -n cma-server get svc`), and the cluster's API endpoint, such as `203.0.113.10/32`. They become `serviceIP`, `serverService`, `serverEgressService` and `apiServerCIDRs` under `egress.gateway` in `cma-values.yaml`. Change `egress.mode` to `gateway` in the same edit, and don't remove the existing `egress` entries.